**Q: I'm new to the claude-for-manufacturing plugin. What is the "intake form" contract for, and is there a filled-in example of one?**

It defines a handoff between two skills. In the claude-for-manufacturing plugin, part of the anthropics/claude-plugins-official repository, the intake form contract (contract version 7) specifies the form that `customer-inquiry-intake` emits and `quote-build` consumes in Chain 1, the chain that runs from a customer's RFQ to a quote. RFQs arrive in no standard format, and the form is the one consistent shape they collapse into.

The contract includes a worked example: a YAML form for a made-up aerospace customer, with one quotable line item that has a real constraint violation. It opens like this:

```yaml
contract_version: 7
site: Fairview
customer: "Example Aerospace"
```